**Troubleshooting: a key in Claude Code doesn't do what you expect**

Claude Code reads custom shortcuts from `~/.claude/keybindings.json`, where each block ties keys to actions in one context (a part of the interface). These symptoms have known causes.

**A list inside a tabbed dialog ignores your keys.** The list reacts only while it has focus. Use `Up` and `Down` to move focus between the tab row and the tab's content.

**Enter opens an agent row although you rebound it.** When a footer item is selected, for example a row in the agent panel below the prompt, `Enter` opens that item. A `Chat` binding of `Enter` to `chat:queueSubmit` or `chat:newline` doesn't change this. `Chat` bindings on keys that the `Footer` context leaves unbound still work, so `Shift+Tab` runs `chat:cycleMode` with an item selected.

**Backspace no longer clears an artifact link from the footer.** Before v2.1.281, Backspace and Delete ran `footer:dismiss`, which dismissed the selected artifact link. The action is now unbound, and assigning a key to it does nothing. A file that names it still counts as valid.

**Your `diff:` bindings never fire.** Actions in the `DiffDialog` context reach only the earlier diff viewer. `/diff` opens that viewer outside fullscreen rendering once you disable the `cc-plugin-diff` mod in `/plugin`. With the mod enabled, `/diff` opens the diff dialog instead.

**Left doesn't go back from a file's diff in that earlier viewer.** Left was the default for `diff:back` in the detail view until v2.1.203 removed it, and `diff:back` now has no default key. Press Escape, which goes back through `diff:dismiss`.